Before handing a changelog-writing agent to colleagues, the maintainer of a photo-gallery app wants proof of two things: the agent can't read the GitHub token, and its GitHub calls still authenticate. She runs self-hosted Claude Managed Agents with the egress gateway on, which is the proxy that swaps placeholders for real secrets.

Two commands settle it. She creates a session with the vault that holds the credential, here one named `GITHUB_TOKEN` that lists `api.github.com`, and asks the agent to run:

```bash
printenv GITHUB_TOKEN
curl -sS -H "Authorization: Bearer $GITHUB_TOKEN" https://api.github.com/user
```

The output of `printenv` is a placeholder beginning with `cma_ph_`, which shows that the sandbox doesn't hold the token. The `curl` command prints the profile of the GitHub account that owns the token, because the gateway replaced the placeholder with the real value in the request.